A long-lived model gateway key stays out of a self-hosted Claude Managed Agents server's settings file. With `inference.provider: gateway` and the `env` supplier, the key lives in an environment variable, and you must give that variable's name in `inference.credentials.env.var`.

```yaml
inference:
  credentials:
    supplier: env
    env:
      var: MY_GATEWAY_KEY  # example name
```

Microsoft Entra ID tokens, from the `azure` supplier, need a scope instead. Add `/.default` to the gateway app registration's application ID URI or application ID, and set the result as `inference.credentials.azure.scope`.